**Is the Microsoft 365 connection in Claude all or nothing? I want help with documents but don't need it touching email.**

You can pick and choose. The Microsoft 365 connector is made up of individual tools, and each can be switched on or off in Claude. Leaving document search on while turning email access off is exactly the kind of setup this supports. It takes two steps:

1. Click "Microsoft 365."
2. Under Tool permissions, toggle the tool on or off.

This differs from the per-chat switch, which enables or disables the whole connector for one conversation through the "+" button in the chat window. Tool permissions is the place to control specific tools.